**Upgrade notes for Java and C# projects that use Skills**

Moving a project to Claude's Java SDK 2.59.0 or C# SDK 12.44.0 calls for two searches. First, look for the type that references a container Skill in beta Messages code: its old name was `BetaSkill`, and the name to use is `BetaContainerSkill`. Second, look for deletions, because versions go away with their Skill when `client.beta.skills.delete()` runs. Both changes arrived on August 27, 2026, and they also apply to Ruby SDK 1.67.0, Go SDK 1.68.0, TypeScript SDK 0.122.0, and Python SDK 1.2.0.